Suppose a developer is moving from Claude Opus 5 to Claude Opus 5.6 and relies on prompt caching and batch requests. The cache read rate changes with the move: it is 10% of the base input price on Claude Opus 5 and 5% on Claude Opus 5.6, so no single figure fits both. Prompt caching rates and batch discounts belong to the full price list, which Claude Platform keeps on its Pricing page at https://platform.claude.com/docs/en/about-claude/pricing.